**Q: The weekly plan Claude made for me is useful, but it's too spread out and I dislike the font. Do I have to fix that by hand or start over?**

Neither. Continue the same conversation and tell Claude what to change, and it will restructure the document it created. It can make the plan more compact or more detailed, adjust the styling, and add information. A single follow-up prompt can cover several changes: "Tighten the spacing so more fits on one page, switch from Times New Roman to Arial, and for each meeting add who's attending and their email address."